The final step of the synthesize-research skill, in Anthropic's product-management plugin, is called Review and Extend. Once the synthesis is generated, Claude is told to ask whether any findings need more detail or different framing. It then offers three kinds of further work: specific artifacts (persona documents, opportunity maps, research presentations), follow-up research plans for the open questions, and a draft of product implications describing how the findings should influence the roadmap.